**Defining what changes and what stays the same in a Claude Code cloud session**

A prompt for a Claude Code cloud session, a session that runs on cloud infrastructure using code from a GitHub repository, should cover two things: what should change and what should stay the same. A refactoring prompt for a `UserService` class in `/src/services/user.go` shows both halves, with the split as the change and the passing tests as the constant:

```
Split it into three focused services:
  - UserAuthService (login/logout/sessions)
  - UserProfileService (profile CRUD operations)
  - UserPreferencesService (settings/preferences)

Ensure all tests still pass.
```